**Comparing the three review skills behind `/commercial-legal:review`**

In Anthropic's claude-for-legal GitHub repository, the Commercial Counsel plugin (commercial-legal) offers the `review` skill as the entry point for checking inbound vendor agreements, non-disclosure agreements (NDAs) and SaaS subscriptions against a team's playbook. It hands work to three skills and combines what they produce into a single memo.

| | nda-review | vendor-agreement-review | saas-msa-review |
|---|---|---|---|
| Example titles | Non-Disclosure, NDA, Confidentiality Agreement | Master Services Agreement (MSA), Professional Services, Statement of Work, Consulting Agreement | Subscription, SaaS, Cloud Services |
| Condition or role | Only when it is the main agreement | Base for the SaaS overlay | Overlay on vendor-agreement-review |
| Document noted for it | None listed | Data Processing Addendum or Agreement (DPA) | Service Level Agreement (SLA) |

The two noted documents have no skill of their own, and their conditions differ. A DPA is noted for the data protection section of vendor-agreement-review both as an exhibit and as a standalone document. An SLA is listed as an exhibit and is noted for the SLA section of saas-msa-review.

One agreement may call for more than one skill. Three common combinations are named:

- An MSA with a DPA exhibit is handled by vendor-agreement-review, with the DPA noted.
- A SaaS subscription with an Order Form and an SLA exhibit is handled by saas-msa-review, which covers all three documents.
- An MSA with an Order Form that auto-renews is handled by vendor-agreement-review plus the saas-msa-review overlay.

Of these three cases, only the last names two skills.